**Opus and Sonnet are on 5.6 now, so Haiku 5.5 must be the previous generation and on its way out, right?**

No. The lifecycle status of Claude Haiku 5.5 is "Active (latest)". The lower version number doesn't mark it as superseded: it sits in the current lineup next to Claude Fable 5.2, Claude Opus 5.6 and Claude Sonnet 5.6, and its comparative latency is rated the fastest of the four.

Claude Haiku 5.5 was released on October 7, 2026, and its retirement is set for no sooner than October 7, 2027. On the Claude API you call it with the model ID `claude-haiku-5-5`. It is built for high-volume, latency-sensitive work such as classification, extraction and routing.